**Q: What's `ap2_mandates.py` in claude-cookbooks?**

It is the module of the `managed_agents/mongodb_on_cma` package that signs and verifies mandates for AP2, the Agent Payments Protocol, using ES256 JWTs. The package supports Anthropic's "Fraud Review Agent with MongoDB Atlas and Claude Managed Agents" cookbook. Its README describes the module as "a crypto black box": the notebook calls it through `verify_mandates` and acts on the verdict that comes back. The signing and verification logic is therefore imported boilerplate, kept apart from the teaching code, such as the retrieval pipeline builders and custom-tool handlers, which the notebook defines inline.